A wallet holding ETH on both Ethereum and Arbitrum has separate TRES balance rows, and each should line up with the corresponding per-chain DeBank entry. Since a native token has no contract to compare, the pairing relies on a case-insensitive `asset.symbol` together with a DeBank `chain` value that fits the row's TRES platform. If no specific chain entry fits, as can happen when TRES or DeBank labels a chain differently, matching falls back to symbol alone as a last resort. These rules belong to tres-asset-balance-validation, a skill in the TRES Finance plugin for Claude Code.